**When `--allowedTools` has no effect on a runner**

If a Claude Code pipeline job's `--allowedTools` flag seems to be disregarded, the runner may carry managed settings with `allowManagedPermissionRulesOnly`; in that case the needed tools have to be allowed in the managed settings themselves. The same pattern holds for other parts of a deployment setup. A release hook has to live in the managed settings when `allowManagedHooksOnly` is set, and MCP servers have to be on the managed allowlist under `allowManagedMcpServersOnly`.